**`AnthropicFullAccess` vs. `AnthropicReadOnlyAccess` on Claude Platform on AWS: what's actually in each?**

`AnthropicFullAccess` grants `aws-external-anthropic:*`, meaning every IAM action in the Claude Platform on AWS namespace.

`AnthropicReadOnlyAccess` grants three things: the `Get*` wildcard, the `List*` wildcard, and `CallWithBearerToken`, the action that lets a principal authenticate with an API key. It contains no `CreateInference`, so it does not allow calls to `POST /v1/messages`.

Both are AWS managed policies and both apply to `Resource: "*"`. Read-only is still wide: `Get*` and `List*` let the principal read every API resource except those under Safety Cases, including file contents and batch results in every workspace.